Tabular data analysis on a CKAN-based open data portal is done through DataStore queries, according to the Claude marketplace listing of a plugin that offers two tools for them. One is `ckan_datastore_search`, and the other, with an `_sql` suffix, is `ckan_datastore_search_sql`. Both belong to CKAN MCP Server, whose tool list additionally contains `sparql_query`.